A freelance developer named Tobias wants to know the order of work before he commits a client's project to a guided process. He has seen hosting decisions left until too late and features started before the tools were chosen.

The Aqua plugin in the Claude marketplace (AQUA: AI-powered Quality & Unified Application Engineering) lays its work out in stages. According to its listing, the workflow runs like this:

1. Adaptation of existing code, or stack research.
2. Deployment setup and cold start.
3. Toolkit and agents.
4. A feature loop built on GitHub Spec Kit, Ponytail and security skills.

For Tobias, this means deployment setup comes early, and toolkit and agents are arranged before the feature loop begins. The first step depends on his client: existing code is adapted, while a fresh project gets research into the technology stack.